**MyGeotab MCP is read-only, correct? Claude looks at the fleet data, and I switch back to MyGeotab to change anything?**

No, the plugin is not described as read-only. Its listing in the Claude marketplace says that MyGeotab MCP lets you act on live fleet data as well as view it. The wording is: "Bring that live data into Claude — then act on it: set up zones and rules, acknowledge faults, and generate reports without leaving the conversation." That gives three kinds of action you can take from inside a Claude conversation, according to the listing: setting up zones and rules, acknowledging faults, and generating reports. The plugin's tool list also includes names such as `Add` and `DismissFaults`.